Claude Code was used at Datadog for large refactors, one of four categories of work described in a July 2026 claude.com article. Two examples came with timelines. Datadog refactored a custom protobuf parser in three days, and it rewrote a metrics control from FoundationDB to Postgres in under three months.